**Q: A teammate says our Zoom chatbot backend should fetch one token, cache it and share it, instead of asking for a fresh one per API call. Is that the recommended way?**

Your teammate has it right. For Zoom S2S (server-to-server) OAuth and Chatbot tokens, the oauth skill of the partner-built Zoom plugin in Anthropic's knowledge-work-plugins repository recommends a strategy it calls "Cache with TTL". TTL means time to live, the period after which a cached entry is dropped.

The skill says to store the access token in Redis with a TTL matching the token's expiration and to share that single token across all requests. It specifically warns against requesting a new token on every API call. These access tokens last 1 hour.